A week ago Deepak trimmed the permissions that his game studio's sign-in requests from its identity provider (IdP). Since then, engineers using Claude Code say their sessions no longer renew in the background the way they used to.

Deepak's change was an override of `oidc.scopes` on the Claude apps gateway. That setting lists the OpenID Connect scopes the gateway asks the IdP for, and its default is `openid profile email offline_access`. His shorter list omits `offline_access`, and that omission is why sessions stopped renewing silently.

He should add the scope back, provided the IdP supports it. The entry for `oidc.scopes` in `gateway.yaml` then takes this value:

```
[openid, profile, email, offline_access]
```

Any list he sets has to include `openid` and should contain only scopes his IdP accepts.